Calling subagents as tools, where the main agent invokes specialists and keeps the user conversation, leaves some failure modes unsolved according to Anthropic's October 22, 2026 article on folding subagents into the main agent loop. Each specialist continues to have its own prompt, context, owner team, and evals. Each call still hands back a lossy summary to the main agent. And every call is a nested model loop, which adds latency. Anthropic nonetheless describes the pattern as a good first step in a migration.